**`schema_enforcement_failed` is not an error status**

`schema_enforcement_failed`, the Claude API stop reason for structured output that missed its schema on models later than Claude 5.5, arrives in a response with a 200 status code. The response has `stop_reason: "schema_enforcement_failed"`, and `stop_details` is `null` (`None` in Python, `nil` in Ruby, `Optional.empty()` in Java). When streaming, find the stop reason in the `message_delta` event. Some platforms and features differ; Amazon Bedrock, for example, returns an error.